**The analyzer's round 1 target**

The analyzer subagent, which proposes changes while a Claude-powered app is hill-climbed on an eval, is always told which metric its round targets. On round 1 that target is the goal agreed with the user before the loop began, along with the guardrail metrics that must hold. Every analyzer also receives the scope and off-limits list and the current version of the artifact being iterated on.